**Q: I'm on the Pro plan, and a coworker told me Claude Code switched my default model from Sonnet to Opus at some point. I assumed that was only for the bigger plans. Is my coworker right?**

Your coworker is right. Claude Code 2.1.280 changed the default model on the Pro and Team Standard plans from Sonnet to Opus. The change brought those two plans in line with Max, Team Premium and Enterprise, so all five plans had Opus as their default model as of that release. The same version also added Claude Opus 5.5 (`claude-opus-5-5`) and made it the default Opus model.